**Using a self-hosted GitHub instance with Claude Code in the cloud**

An organization that runs its own GitHub instance can still use Claude Code cloud sessions with it, provided the plan is Team or Enterprise. Cloud sessions themselves are offered more widely, on Pro, Max, Ultra, and Team plans and to Enterprise users whose seat includes Claude Code, but support for self-hosted GitHub is listed for those two plans. The supported product is GitHub Enterprise Server.